**Getting vulnerability agent findings into an issue tracker**

*Q: The Cookbook's vulnerability agent ends by printing JSON findings. Since the prompt includes a schema, I figure I can send that straight to our tracker, right?*

A: Validate it first. In the Claude Cookbook's vulnerability detection agent tutorial (April 22, 2026), built on the Python Claude Agent SDK, the report step is a `query()` call with no tools that is prompted to follow a schema. The suggested route to a tracker has three steps:

1. Check the JSON against the report schema with `jsonschema`. In production, retry when validation fails.
2. Map the findings to SARIF or to your tracker's ticket schema.
3. POST the result.

Each finding carries six required keys to map: `id`, `category`, `severity`, `file`, `description` and `recommendation`. `severity` must be `critical`, `high`, `medium` or `low`, while the other five may be null.